**Any way to try clinical-note-extract without supplying my own notes?**

Yes. The clinical-note-extract skill, part of Anthropic's experimental Claude for Healthcare plugin, ships sample material in its `assets/` folder. There is a synthetic pulmonology note, `sample-note.md`, and there are two sample schemas, `pft.json` and `ade.json`, under `sample-schemas/`. A schema is the list of variables that the skill should extract from a note.

The plugin installs with two commands:

```
/plugin marketplace add anthropics/healthcare
/plugin install healthcare@healthcare
```

The skill's README then suggests this prompt for a first run:

```
Use clinical-note-extract on the sample PFT case
```